**Q: How do I wire my own false positive rules into claude-code-security-review?**

It takes two steps. First, create a text file holding your filtering instructions, meaning the criteria that tell the Claude Code Security Reviewer Action which findings are false positives. The documentation suggests `.github/false-positive-filtering.txt` as an example path. Second, point the action at that file in your GitHub Actions workflow, using the `false-positive-filtering-instructions` input under `with:`:

```yaml
- uses: anthropics/claude-code-security-review@main
  with:
    false-positive-filtering-instructions: .github/false-positive-filtering.txt
```

The value is the path to the file, so if you choose a different name or location, change that line to match. Anthropic's README for the repository recommends the Claude Security plugin's GitHub Action instead of this action.